**Decision guide: approaching an agentic AI request with the framework in Anthropic's CISO webinar**

Anthropic's on-demand webinar "Secure the Advantage: A CISO's Guide to Agentic AI" outlines a way for a chief information security officer (CISO) to handle a request to use agentic AI, meaning AI that can take actions on its own. The steps below follow the topics that Anthropic lists for the session.

1. **Set aside the yes-or-no framing.** The mental model taught in the webinar rejects treating a request as a binary "AI yes or no" decision.

2. **Split the request into parts.** A request is broken down into specific actions, scopes and blast radii that a security leader can actually reason about. A blast radius is the extent of what could be affected if something goes wrong.

3. **Weigh capability against risk.** Jason Clinton, Deputy CISO at Anthropic, describes how he evaluates this tradeoff. His questions are whether a given agentic capability is ready for enterprise deployment or not, and which controls matter for a system that acts by itself.

4. **Look at the governance primitives.** The webinar names four basic controls as the ones that matter: scoped permissions, egress control, telemetry routing and admin-paced rollout. It covers what good looks like in practice and the questions to put to vendors.

5. **Compare with peers.** The session also reports what CISOs with agentic AI deployments already under way at enterprise scale are prioritizing, and which patterns set thoughtful rollouts apart from incident-generating ones.